**Q: We use authenticator-app codes and push approvals, which I thought counted as strong MFA. Will they work for Specialized Access in the Cyber Verification Program?**

Neither qualifies. Specialized Access in Anthropic's Cyber Verification Program requires phishing-resistant multi-factor authentication (MFA), which means one of three methods:

- a FIDO2/WebAuthn security key
- a passkey, either on the device or in a password manager
- a smartcard/PIV

The definition is consistent with the CISA fact sheet "Implementing Phishing-Resistant MFA" and NIST SP 800-63B-4. SMS, voice, emailed codes, authenticator-app codes, and push approvals do not qualify. Email magic-link sign-in must also be disabled, so adding passkeys while leaving magic links on does not meet the requirement.